Agent Skills, the modular packages of instructions and resources that extend Claude, offer three key benefits. The first is specialization: Claude's capabilities are tailored to domain-specific tasks. The second is reduced repetition, since a Skill is created once and then used automatically. The third is composition, meaning that several Skills can be combined to handle complex tasks that take multiple steps.